**Q: How much of Uber's code gets AI review, and how did they roll that out?**

An AI reviewer sees 90% of the 65,000 diffs (code changes) that Uber ships each week, according to the episode of Office Hours with Boris Cherny featuring Uber CTO Praveen Neppalli Naga. He told Cherny, the creator of Claude Code at Anthropic, that Uber got there through three moves. It started with a few small experiments. It had its best engineers coach others. And it matched each task to the right Claude model.